No additional Google Cloud configuration is needed for Anthropic to validate the identity token a workload presents during Workload Identity Federation (WIF), the exchange that yields a short-lived Claude API access token. Validation happens directly through standard OpenID Connect (OIDC) discovery. A developer who decodes a Google-signed token from Cloud Run or Compute Engine and reads its `iss` claim will find the issuer behind this: `https://accounts.google.com`.